`client.beta.vaults.credentials.create(...)` is the SDK method that adds a credential to a vault in Claude Managed Agents (beta). A vault is a store of credentials that Anthropic manages for you, and it has to exist first, so this method is the second call in the setup. The first is `client.beta.vaults.create(...)`, which makes the vault itself. When you make that first call, you decide whether each tenant or user gets a vault or whether one vault is shared, according to your application's model.